Fatima, a site reliability engineer, wants her Go deployment script to check a key record that her Anthropic organization registered earlier. So far she has only fetched the record and looked it over herself.

For an external key, the Anthropic Go SDK offers a dedicated beta method: `client.Beta.Organization.ExternalKeys.Validate`. It validates the key by sending POST /v1/organizations/external_keys/{external_key_id}/validate. Although it is a POST, the method accepts no params struct; the context and the `externalKeyID` string are its only arguments. The result has its own type, `*anthropic.BetaOrganizationExternalKeyValidateResponse`, which differs from the `*anthropic.BetaExternalKey` that `Get` returns. With `client` as the SDK client and `ctx` as a `context.Context`, the call looks like this:

```go
result, err := client.Beta.Organization.ExternalKeys.Validate(ctx, externalKeyID)
if err != nil {
	return err
}
fmt.Printf("%+v\n", result)
```